# Decision guide: where an audit finding goes in the single-agent-loop-kit plan

During Step 0 (Audit) of Anthropic's single-agent-loop-kit skill, Claude examines a router and its subagents and records findings in `single-loop/PLAN.md`. The audit fills in six sections of that file. To fold a subagent means to turn it into a skill, tools, or both in the main agent.

| What was found | Plan section |
| --- | --- |
| The decision for an agent, with its reason and evidence, in one line | Verdicts |
| Code that goes away as subagents fold | Glue |
| Prompt content that the fold step will need | Prompt notes |
| A merge, fold or as-tool change to carry out | Worklist |
| Conflicting rules, unclear ownership, or a tool that could return less | Open questions for owners |
| An agent with the verdict `keep`, whose full handoff stays | Left as it is, and why |

**Does a line in a prompt belong in Prompt notes?** It does if any of these questions gets a yes.

- Is the rule really a hard limit? The kit places such rules in a tool, where enforcement is possible.
- Does it set persona or tone?
- Does it give an instruction about another agent, as in "ask the router to call X first"?
- Is it a rule that one of several teams added to the router prompt? Note it, and note any such rules that contradict each other.

Contradictory router rules touch two sections. Prompt notes records them for the fold step, and conflicting rules are also one of the three things listed under Open questions for owners.